Pick a Security posture control that has no attestation and whose result nobody depends on. Ask a colleague who is able to attest, but is absent from your list of attestation managers, to attest to it and afterward clear the attestation. The choice of control matters: while the attestation stands, it can change the control's result. Allow time, since the attesting and clearing activities may be slow to appear in the Compliance API Activity Feed. These steps are how to see the sample allowlist rule fire.